`--capacity 1` is the setting to use on runners that the Claude Code self-hosted runner orchestrator spawns on demand. In self-hosted environments, which are in public beta on Team and Enterprise plans, a spawned runner registers with a work order, a single-use signed token. A session-bound work order registers exactly one runner, bound to that one session. Any higher capacity only adds slots that never receive work, and the runner logs a warning about it at startup.